**`web_search` and `web_fetch` compared**

`web_search` and `web_fetch` are both server tools in the Claude API, run on Anthropic's infrastructure with no handler code in your application. Web search looks across the web for information beyond Claude's knowledge cutoff and cites its sources. Web fetch retrieves the full content of webpages and PDF documents that are specified. A Python SDK request enables web search with this entry:

```python
tools=[{"type": "web_search_20260209", "name": "web_search"}]
```